**I've used the employment-legal plugin from claude-for-legal for a while, and I assumed the closing menu in wage-hour-qa is always the same fixed five choices. Is that right?**

Not quite. The next-steps decision tree that ends a wage-hour-qa answer does have five default branches: draft the relevant document (written in the skill as "draft the X"), escalate, get more facts, watch and wait, and something else. However, the skill describes those branches as "a starting point, not a lock-in." Claude is told to customize the options to whatever the skill just produced, so the branches offered after a final-pay answer need not read the same as those offered after a borderline exemption question. The defaults are where Claude begins, and the lawyer picks from the tailored list.